Imagine a nightly research agent whose session stops partway through its work after costing about $20. If its Claude Managed Agents (beta) scheduled deployment carries a cap of `"2000"` (cents), this is expected: the session's own list cost hit the limit it received at startup. Being started by a schedule gives a session no special treatment here, as it follows the usual rules for budgeted sessions. The pause is reported as `budget_reached`.